**Q: What actually happens between a user hitting Send in my chat app and Claude's answer showing up? I'm using Claude on Google Cloud's Vertex AI.**

There are five steps:

1. **Request to Server:** your web or mobile app sends the user's text to your own server.
2. **Request to Vertex:** your server sends an API request to Vertex AI.
3. **Model Processing:** Claude generates the reply.
4. **Response to Server:** Vertex AI returns the result to your server.
5. **Response to Client:** your server forwards the generated text to the app, where it appears in the chat interface.

The full round trip takes seconds. Knowing these five steps helps you architect the system and debug it when issues arise.